To point QuickDesign's saved-design commands at a Supabase REST base other than the production project, which is the default, a user of the QuickDesign CLI sets an environment variable. The setting affects the `design` subcommands alone, for example `quickdesign design download <id> -o ./out.jpg`, and no other command group in `@quickdesign/cli` reads it. That variable is named `QUICKDESIGN_SUPABASE_URL`.